**Q: Who runs Claude Community Events, and what are they for?**

Claude Community Ambassadors host them. An Ambassador is someone who builds and leads the Claude Community in their own city, with support from Anthropic. The events are held globally, and their purpose is to let attendees meet other people who are building with Claude. Anthropic's own wording for the invitation is "Meet others building with Claude, and keep thinking." Events listed on the Claude Community page at claude.com have included gatherings in Barcelona, Kagoshima, Sendai, Fukuoka, Bhopal, Bangalore and Halifax.